**All outbound traffic at our company goes through a corporate proxy. Will self-hosted Claude Code runners work behind it?**

Yes, corporate egress proxies are supported in Claude Code self-hosted environments (public beta on Team and Enterprise plans). The runner, which executes sessions on your hosts, and the optional autoscaling orchestrator honor proxy and mTLS environment variables such as `HTTPS_PROXY` and `NO_PROXY`. Set them in each process's own environment. They cover calls to Anthropic's control plane and the built-in clone for HTTPS remotes. They also cover the orchestrator's SCM connector WebSocket, though that connector isn't available. Sessions inherit the variables from the runner that spawns them.

One requirement applies to the proxy itself: it must not buffer responses, because session streaming uses server-sent events over HTTPS.